# Routing rules for a gateway that serves Claude Opus 4.8 and Claude Fable 5.2 side by side

A gateway that sends most Messages API traffic to `claude-fable-5-2` while retrying some requests on `claude-opus-4-8` can't forward one identical request to both. These rules cover the differences.

**Rule 1: set `speed` per target.** Fast mode is opt-in on Claude Fable 5.2: a request carrying `speed: "fast"` can run in fast mode and is charged fast mode prices. Claude Opus 4.8 has no fast mode and answers that setting with an error. The retry path has to delete `speed` before it calls Claude Opus 4.8. If nobody wants fast mode, delete the field everywhere.

**Rule 2: set the advisor per executor.** With the advisor tool, which is in beta, the executor is the model running the request and the advisor is the model it consults. Claude Opus 4.8 as executor can use a plaintext advisor such as Claude Opus 4.8 itself. Claude Fable 5.2 as executor accepts just two advisors, Claude Fable 5.2 and Claude Mythos 5.2, and both return an encrypted `advisor_redacted_result` block. Gateway logic that reads the advice text can't work on that route and must be removed.

**Rule 3: keep thinking blocks when promoting a conversation.** A conversation that began on Claude Opus 4.8 can move to Claude Fable 5.2 with its reasoning intact, because the newer model reads those earlier thinking blocks.

**Rule 4: don't count Priority Tier for both routes.** Claude Opus 4.8 supports Priority Tier, and Claude Fable 5.2 doesn't. An organization holding a Priority Tier commitment needs a separate capacity plan for the traffic it moves.